A logistics company prototyped its dispatch assistant directly against the Claude API, where a declined request is retried on a second model within the same call. Production will run through Amazon Bedrock, and the TypeScript developer wants the same rescue behavior after the move.

The prototype relies on the server-side `fallbacks` parameter, a beta feature that names the model to re-run a refused request, as in `fallbacks: [{ model: "claude-opus-4-8" }]` on a `claude-fable-5-2` call. That parameter is unavailable on Amazon Bedrock, Vertex AI and Microsoft Foundry, and Anthropic's docs don't list it for Claude Platform on AWS. On all four platforms, the TypeScript SDK's alternative is client-side: register `betaRefusalFallbackMiddleware` on the client. For the dispatch assistant, the migration means taking `fallbacks` out of the requests and registering that middleware on the client used for Bedrock.